**After sending `user.define_outcome` to a Claude Managed Agents session, I've been following up with a user message saying "go ahead". That's needed to trigger the run, isn't it?**

It isn't, and you can drop it. In Claude Managed Agents (beta, header `managed-agents-2026-04-01`), the `user.define_outcome` event states the end result you want and the rubric for grading it, and the agent starts work immediately on receiving it. No additional user message event is required.

For example, sending this one event to the session is enough to begin:

```json
{
  "type": "user.define_outcome",
  "description": "Build a DCF model for Costco in .xlsx",
  "rubric": { "type": "file", "file_id": "file_01..." },
  "max_iterations": 5
}
```

A `user.message` event remains available if you want to direct the agent's work as it progresses.